**Newbie here. Compaction wiped the effort level I'd set mid-conversation. Where exactly do I put it back, and do I move it on each new turn?**

Put it in a `role: "system"` message directly after your new `user` message. The same placement works for an instruction or a tool change. In the Claude API's compaction beta (`compact-2026-09-04`), `messages` then run:

1. The compaction block
2. The kept turns (those following the block), if any
3. Your `user` message
4. The `role: "system"` message

Don't move it afterward. On later requests, leave those entries as they are and add new turns after the system message. On models with preserved thinking, a system message placed before or between the kept turns invalidates every kept thinking block that comes after it.